**My understanding is that Zocks is a closed product, so our developers couldn't use its client data in our own agents. Is that so?**

That's mistaken. Firms can connect client intelligence from Zocks, the AI assistant for financial advisors, to their internal tools and AI agents. They can also build their own workflows on it. Under the heading "Build on it," the Zocks listing on the Claude Marketplace specifies that those workflows run on the same client data the firm's advisors use every day.